`ResultMessage` is the dataclass that the Python Agent SDK (`claude-agent-sdk`) uses for the final result message, which carries cost and usage information. Six fields have no default and are always present. The other thirteen are optional and default to `None`.

```python
@dataclass
class ResultMessage:
    subtype: str
    duration_ms: int
    duration_api_ms: int
    is_error: bool
    num_turns: int
    session_id: str
    stop_reason: str | None = None
    total_cost_usd: float | None = None
    usage: dict[str, Any] | None = None
    result: str | None = None
    structured_output: Any = None
    model_usage: dict[str, ModelUsage] | None = None
    permission_denials: list[Any] | None = None
    deferred_tool_use: DeferredToolUse | None = None
    errors: list[str] | None = None
    api_error_status: int | None = None
    uuid: str | None = None
    terminal_reason: str | None = None
    origin: MessageOrigin | None = None
```

Code that reads an optional field has to allow for `None`.